A fall of more than 20% in the number of leads, compared with the prior period, is where the default status turns red. Smaller declines, from 0% to 20%, are yellow, and a steady or rising count is green. These limits, which an owner should adjust to real targets, make up the lead volume entry under funnel conversion in the thresholds file of Anthropic's growth-pulse skill, part of the small-business plugin.